**We're launching a second API domain. What goes in the request that extends an existing Claude Tag credential to it?**

Two things go in: the complete host list and the secret. In the Claude Tag API (beta, Claude Enterprise organizations only), a sent `allowed_hosts` or `path_prefixes` replaces the whole list, so include the old host too. The update also lets the credential match requests it didn't match before, so it returns `400` with `credential_auth_required` unless `auth` carries the secret. For a `basic` credential, send this body with `POST /credentials/{credential_id}` under the Bundle's URL:

```json
{
  "allowed_hosts": ["api.example.com", "api2.example.com"],
  "auth": {
    "type": "basic",
    "username": "YOUR_USERNAME",
    "password": "YOUR_PASSWORD"
  }
}
```